At a logistics firm, the engineer who wrote a Claude-based shipment-tracking chatbot has been asked to connect the firm's own Google Cloud encryption key. He is unsure whether his account is allowed to do it or whether a colleague has to.

For customer-managed encryption keys (CMEK) with Google Cloud KMS, the required role depends on the product:

| Product | Role needed |
|---|---|
| Claude Platform | Organization Admin |
| Claude Enterprise | Owner or Primary Owner |
| Claude Models on Google Cloud (Anthropic managed) | `roles/claude.admin` IAM role |

If the chatbot runs on Claude Models on Google Cloud (Anthropic managed), `roles/claude.admin` replaces Organization Admin. The other Claude Platform prerequisites still apply there, as do those that are not specific to any product. On that product he also opens the Claude Console from Google Cloud.